**New to prompt caching on Claude. There are two expiry options and I can't tell which one I need.**

Both are set on the `cache_control` marker, and TTL (time to live) is how long the entry lasts:

```json
"cache_control": {"type": "ephemeral"}
"cache_control": {"type": "ephemeral", "ttl": "1h"}
```

The first line gives the default 5 minutes, and the second gives 1 hour. Decide by the time between the start of one request and the start of the next request with the same prefix.

- **Less than 5 minutes:** use the 5-minute TTL.
- **5 to 60 minutes:** use the 1-hour TTL. Claude Fable 5.2, Claude Fable 5.1, Claude Mythos 5.2 and Claude Mythos 5.1 usually do better on the 5-minute TTL with keep-alive requests that refresh the entry.
- **More than an hour:** neither TTL helps directly.